**Worked example: preparing one task before opening AI**

Priya is taking Claude Academy's AI Fluency for Builders course and has reached the exercise on the 4D Framework for AI Fluency. Part II asks her to pick a real, waiting task from her builder brief, the document of goals, concerns, and tasks she made in the previous lesson. She chooses to write a script that imports customer orders from a spreadsheet.

Before she opens AI, the exercise has her write down two things.

*Which competencies apply?* Her first thought is Description, meaning clear communication of what she needs and how she wants AI to approach it. She has to explain the column layout and her intent for rows with missing values, which is a question of conveying requirements and intent. Then she notices Delegation, the decision about what AI handles and what stays with her. She wants AI to draft the parsing code, and she will keep the choice of how orders map to her database. She adds Discernment and Diligence as well, since she will review the draft and be the one who ships it. A list with several entries is normal, because most real tasks involve more than one of the four competencies.

*What does "good enough" look like?* She writes: "A readable draft that handles my three sample rows."

With both notes on paper, she takes a single round with AI. The draft parses the rows and lacks error messages. She stops there, because the exercise asks for a useful starting point and tells learners not to aim for a finished product.